"It's uploaded already and well short of the page cap, so why does it still fail?" The developer of a real-estate listing tool is stuck on a glossy development brochure packed with full-page photographs. It was stored with the Files API and referenced by `file_id`.

Uploading keeps the request payload small, but it's no promise of success. With Claude's PDF support, a request involving a large PDF can fail before the page limit, and that holds for Files API uploads too.

Two remedies are worth trying. One is to cut the brochure into sections, say floor plans, amenities and pricing, and send them in separate requests. The other addresses file weight: Claude processes each page as an image, so downsampling the embedded photographs to a lower resolution can help a large file go through.